The Actively plugin for Claude, which connects users to Actively AI's per-account agents, has one group of tools for agent memory and another for agent decisions. The memory tools are `get_agent_memory`, `get_agent_memory_sections`, `get_bulk_agent_memory` and `search_agent_memory`. For decisions, the plugin offers `get_agent_decisions`, `get_agent_decisions_sections` and `get_bulk_agent_decisions`. Together the two groups account for seven of its 13 tools.